High-volume or latency-sensitive traffic on Claude Sonnet 5, such as chat and non-coding requests that prioritize quick turnaround, belongs at `low`. A team that wants savings but also wants something comparable to Claude Sonnet 4.6 at `high` should instead step down from Claude Sonnet 5's default of `high` to `medium`. Both choices are made with the effort parameter, the control for token spending. In Python with the Messages API:

```python
import anthropic

client = anthropic.Anthropic()

response = client.messages.create(
    model="claude-sonnet-5",
    max_tokens=4096,
    messages=[{"role": "user", "content": "Explain what a database index does"}],
    output_config={"effort": "medium"},
)
```